When something fails while a Claude Managed Agents (beta) session is processing, the details come in a typed `error` object (`Error` in C# and Go) containing `retry_status` (`retryStatus` in Java and PHP, `RetryStatus` in C# and Go). The event that delivers this object is `session.error`. Deleting a session closes any event stream still active and stops all further events, which is signaled by `session.deleted`.